**`APIStatusError`, `APIStatusException` and the other all-status handlers**

`APIStatusError` (Ruby) and `APIStatusException` (PHP) catch each error response from the Claude API, whatever its HTTP status. `AnthropicServiceException` does so in Java. All three also pick up error events that arrive inside a stream. The Go and Rust equivalents, `errors.As(err, &apierr)` and `CallError::Api(error)`, deal with error responses only; stream error events get their own check, `errors.As(stream.Err(), &apierr)` in Go and `StreamError::Event(error)` in Rust.

```go
var apierr *anthropic.Error
if errors.As(err, &apierr) {
	// any error response
}
```